**`.env`, `.npmrc`, `.pem`, and other project files to keep from an agent**

These project files commonly hold credentials and should be excluded or sanitized before a directory is mounted for a Claude Code or Agent SDK agent, even when the mount is read-only:

| File | Risk |
| - | - |
| `.env`, `.env.local` | API keys, database passwords, secrets |
| `.npmrc`, `.pypirc` | Package registry tokens |
| `*-service-account.json` | GCP service account keys |
| `*.pem`, `*.key` | Private keys |

Copying only the needed source files, or using `.dockerignore`-style filtering, is worth considering as well.